# How to secure an MCP server before launch

A server that works on a developer's machine is not yet ready for real users. The MCP (Model Context Protocol) specification requires four protections of every server. The steps below apply them to a meeting room booking server written with the MCP Python SDK, then deal with API keys.

**Step 1: Validate inputs.** Declaring `hour: int` confirms only that the value is an integer, so 99 would pass. To limit the value to 0 through 23, wrap the type in `Annotated` from `typing` and add `Field` from `pydantic`. The minimum goes in `ge` and the maximum in `le`:

```python
from typing import Annotated
from pydantic import Field

async def book_room(
    room_id: int, day: date, hour: Annotated[int, Field(ge=0, le=23)]
) -> dict[str, Any]:
    """Book a room for one hour. Use an id from find_available_rooms."""
```

**Step 2: Control access.** Booking should be possible only for people who are allowed to book rooms.

**Step 3: Rate limit tool calls.** A single caller must not be able to reserve every room.

**Step 4: Sanitize outputs.** Text that arrives from the API and is passed along in a tool result, such as a room's name, should not be able to carry instructions to Claude.

**Step 5: Protect the API key.** When the booking API requires a key, store it in an environment variable and have the server read it from there. Committed code, URLs and logs are all places from which a key can leak.